Whenever a tabletop campaign reaches a major battle, a game-master companion app starts a fresh conversation with heavier settings and pastes in a summary. Players complain that details go missing.

Per-message effort in the Claude Messages API removes the need to restart. Effort is the level of work Claude spends on a response. To set a new level for later turns, the app adds a `system` message to the `messages` array of the ongoing conversation. This kind of change keeps the prompt cache.

The model has to support per-message effort. Claude Sonnet 5.5 does on supported platforms, through a per-message `output_config`. One exception applies on that model: with `thinking: {"type": "between_tools"}`, a per-message `output_config.effort` at a different level gets a 400 error, so varying effort by turn calls for adaptive thinking.